Version information goes in the request body, not in a header, when cURL calls Claude Models on Google Cloud (Google managed). A developer who wants API version `2026-10-21` writes it next to the other fields, and `vertex-2023-10-16` is also accepted in the same spot. The field that holds it is `anthropic_version`:

```json
{
  "anthropic_version": "2026-10-21",
  "max_tokens": 1024,
  "messages": [{"role": "user", "content": "Hey Claude!"}]
}
```

With the Anthropic SDK there is nothing to write by hand. The SDK takes the API version it uses for the Claude API and assigns that to `anthropic_version` itself.